A Claude Managed Agent at ABC Legal, the U.S. legal document delivery company, is described by configuration files holding its prompt, tool list, schedule, credentials and memory. Those files sit in a git repository alongside the company's software. The only way to change anything about an agent is a pull request that someone approves, so every agent gets version history, code review, rollback and an audit trail.